# Fact sheet: status, platforms and models for fine-grained tool streaming

**What it is.** A Claude API feature that passes a tool's input to the client while Claude is still generating it. The server neither buffers the input nor validates it as JSON, so the client may see partial or invalid JSON.

**Who it is for.** Latency-sensitive applications. Dropping the buffering step shortens the wait for the first fragment of a large parameter, for example a block of code or a document.

**Release status.** Stable.

**Data retention.** Eligible for zero data retention (ZDR). Restrictions apply to Covered Models.

**Platforms.** The status is stable on each of these:

- Claude API
- Amazon Bedrock
- Amazon Bedrock (bedrock-runtime)
- Claude Platform on AWS
- Claude Models on Google Cloud (Anthropic managed)
- Claude Models on Google Cloud (Google managed)
- Microsoft Foundry

**Supported models, by family.**

| Family | Model IDs |
|---|---|
| Fable | `claude-fable-5-2`, `claude-fable-5-1`, `claude-fable-5` |
| Mythos | `claude-mythos-5-2`, `claude-mythos-5-1`, `claude-mythos-5`, `claude-mythos-preview` |
| Opus | `claude-opus-5-6`, `claude-opus-5-5`, `claude-opus-5`, `claude-opus-4-8`, `claude-opus-4-7`, `claude-opus-4-6`, `claude-opus-4-5-20251101` |
| Sonnet | `claude-sonnet-5-6`, `claude-sonnet-5-5`, `claude-sonnet-5`, `claude-sonnet-4-6` |
| Haiku | `claude-haiku-5-5`, `claude-haiku-4-5-20251001` |

The table holds twenty models. Two of them are listed with a dated ID: `claude-opus-4-5-20251101` and `claude-haiku-4-5-20251001`. A team that runs `claude-sonnet-4-6` on Amazon Bedrock, for instance, finds both its model and its platform on these lists.